A Claude API request that gets refused can be retried on another model, but the conversation may already have been cached on the first model, and caching it again would mean paying twice. Claude Platform has a feature that removes this double cost. It is called fallback credit, it is currently in beta, and requests opt in by sending the beta header `fallback-credit-2026-07-01`.